**Our saved filter says `products[]=claude-tag`. Will it break when we move from the Claude Enterprise reports to the Usage and Cost Analytics API?**

The filter is fine. On the beta `/analytics/usage` and `/analytics/cost` endpoints, `products[]` accepts both `claude-tag` and `claude_tag`. The response is where the spelling changes. The legacy Claude Enterprise reports label Claude Tag usage `product: "claude-tag"`, and the Usage and Cost Analytics API labels it `product: "claude_tag"`. Any code that compares, maps or joins on the returned value has to use the underscore form. In Python, on rows grouped by `product`:

```python
for row in rows:
    if row.group.product == "claude_tag":
        print(row.cost.amount)
```

Here `rows` is the result of `client.beta.organization.analytics.cost.list(...)`.